# A week of scheduled posts under the oncall-kit template

This timeline follows the two read-only scheduled routines in `templates/routines.md` from Anthropic's oncall-kit, a reference implementation that is not maintained. A routine is a standing instruction that a person pastes into the incident channel for Claude. The times are the template's placeholders, which a team replaces with its own.

**Before the week starts.** Each schedule needs a timezone, as in "9am {{TZ}}". If it is omitted, the schedule defaults to UTC.

**Monday, 8am.** Routine 1, the weekly handoff, asks Claude to run the repo's handoff skill (a markdown instruction file) for the past week and post the result in the channel. The kit's rough budget for a handoff is 50–150k tokens.

**Every weekday, 8:30am.** Routine 5, the morning sitrep, directs Claude to read `paging-log.md`, the `lessons.md` entries written since the last sitrep and the open incident records. The post is capped at 6 lines. It covers each open incident with its state and a one-line story, yesterday's log-tier observations worth a human eye, and any zombie, meaning an incident that is open and has been silent for longer than a threshold (24h in the template).

**A morning with nothing to report.** When there are no open incidents and no log-tier entries, the sitrep instruction is to post nothing at all.

**End of the week.** The kit estimates that a quiet week costs about one handoff. Each triage adds roughly 30–100k tokens, and a page-severity triage with parallel fan-out can cost several times that. Teams that opt into the weather status routine spend about 2–5k per full cycle and ~0.3k per early exit. All of these are order-of-magnitude figures that vary by model and stack, and the kit says to measure during the pilot.